# How to Add a Message Loop to a Zoom Video SDK Console App on Windows

The Zoom plugin's Windows Video SDK guide says that the fix for callbacks that don't fire is a `PeekMessage`/`TranslateMessage`/`DispatchMessage` loop on the thread that calls `joinSession()`, and it describes this loop as not optional. A message loop is code that repeatedly takes Windows messages from the thread's queue and dispatches them. These steps follow the plugin's example for a console application with no GUI.

1. Call `CreateZoomVideoSDKObj()`, which returns an `IZoomVideoSDK*`.
2. Initialize the SDK with `sdk->initialize(params)`.
3. Register the delegate, the object whose methods are the callbacks, with `sdk->addListener(...)`. This call must come before `joinSession()`.
4. Join with `sdk->joinSession(context)`.
5. Run the message loop.
6. Once the loop ends, call `sdk->leaveSession(false)` and then `sdk->cleanup()`.

```cpp
int main() {
    IZoomVideoSDK* sdk = CreateZoomVideoSDKObj();
    sdk->initialize(params);
    sdk->addListener(new MyDelegate());
    sdk->joinSession(context);

    bool running = true;
    while (running) {
        MSG msg;
        while (PeekMessage(&msg, NULL, 0, 0, PM_REMOVE)) {
            if (msg.message == WM_QUIT) {
                running = false;
                break;
            }
            TranslateMessage(&msg);
            DispatchMessage(&msg);
        }
        Sleep(10);
    }

    sdk->leaveSession(false);
    sdk->cleanup();
    return 0;
}
```

Two loops are nested in step 5. The inner `PeekMessage` loop examines each message it retrieves: `WM_QUIT` sets `running` to false and stops processing, while any other message goes through `TranslateMessage(&msg)` and `DispatchMessage(&msg)`. After the inner loop, the outer `while (running)` loop calls `Sleep(10)`, a short pause that avoids 100% CPU use.